**Q: I assumed the launch approvers only need to get involved once the agent is built and there are results to show them. Is that how Anthropic's engineers handle it?**

No. The playbook that Anthropic's forward deployed engineering (FDE) team uses for taking enterprise agents to production has the acceptance criteria, the bar an agent must meet, agreed early and with the right stakeholders. The criteria are set in Phase 2 (Discover and design), and evidence against them is gathered in Phase 3. The payoff arrives at go-live sign-off in Phase 4, where, in the words of the FDE team, "The approvers are confirming a bar they set with evidence they asked for." By then the go-live decision should be close to mechanical.